# How a Zoom Meeting Runs Inside an Electron App, Step by Step

The Zoom plugin for Claude, a partner-built plugin in the `anthropics/knowledge-work-plugins` repository, describes a typical five-step flow in its Electron Meeting Embed use case. The flow covers the life of a Zoom meeting embedded in a desktop Electron application, from the first credential to the final teardown. It relies on Zoom's Meeting SDK, and the work is split between a backend and the Electron app.

1. **Sign the token.** The backend signs a Meeting SDK JWT (JSON Web Token). The flow specifies that this token is short-lived. This is the only step that the flow assigns to the backend.
2. **Initialize and authenticate.** The Electron app starts up the SDK and authenticates.
3. **Enter the meeting.** The app either joins or starts the meeting, and it binds controllers.
4. **Add advanced modules where needed.** Raw data, webinar and whiteboard are the advanced modules that the flow names. All of them are optional, and their place in the sequence is after the app has entered the meeting and bound its controllers.
5. **Leave and clean up.** The app leaves the meeting and performs explicit SDK cleanup.

Step 4 is the only one that the flow marks as optional, so an app that needs none of those modules moves from step 3 to step 5. The closing step has two parts: leaving the meeting is one action, and the explicit cleanup of the SDK is a second action that the Electron app carries out itself.